The Python `AnthropicVertex` client takes a `region` value, such as `"global"`, when it is created for Claude Models on Google Cloud (Google managed). A developer who plans to change that value needs to know whether the new region carries the Claude model in use, and may also want that model's retirement date. Google Cloud publishes both pieces of information, since Google runs this offering within its Agent Platform. The per-region model list and the retirement dates appear together on "Anthropic Claude models on Agent Platform," found at https://docs.cloud.google.com/gemini-enterprise-agent-platform/models/partner-models/claude.

```python
from anthropic import AnthropicVertex

project_id = "MY_PROJECT_ID"
region = "global"

client = AnthropicVertex(project_id=project_id, region=region)
```